One team at a logistics company ships three products on the Claude API: a delivery-estimate widget, a dispatcher chat, and an agent that rebooks shipments using tools. In all three the model thinks before answering, and the team wonders whether each can show something different during that pause.

The `display` field on the thinking configuration controls this, and it offers three kinds of behavior. The first streams nothing readable, which can start the final text sooner while the thinking still runs in full; that is worth testing for the widget, where only the answer matters. The second streams a readable summary of the thinking, suited to the dispatcher chat, although on some models it arrives only when thinking ends. The third streams the short progress notes that some models write between tool calls, suited to the rebooking agent.

The team should confirm each option's value and support for its model.